Bringing an offline SRE Agent panel to life in an on-call dashboard involves setting up an environment, defining an agent, starting a session and handling a stream of events. Anthropic's "Ship Your First Managed Agent" workshop has Claude Code write each of those pieces. The workshop identifies that set of four (agents, environments, sessions and events) as the core resources of Claude Managed Agents.